**Q: I run paid campaigns and paste daily spend into a sheet by hand. How does Anthropic's Austin Lau track budget pacing with Claude Cowork?**

A: Lau connects Claude Cowork to Google Ads and Meta Ads and creates a live artifact, which he describes as basically an HTML dashboard, in the Claude desktop app. It automatically pulls in his daily spend and calculates pacing toward the budget goal. He tells Claude in plain English how to filter campaigns and what to look out for, and because the ad platforms are integrated through his connectors, he can update the dashboard at any time. He contrasts this with manually exporting each channel's daily spend into Google Sheets, or paying for a third-party tool to extract, transform and load the data.